Coding bootcamp instructor Yasmin has set Claude Code to run a script after each file edit. What she cannot work out is how the script learns which file changed, or how to lint only the JavaScript and TypeScript ones.

The plugin-dev plugin in Anthropic's anthropics/claude-plugins-official repository shows how in `check-quality.sh`, the example script in its hook patterns reference for a `PostToolUse` hook with the matcher `Write|Edit`:

```bash
#!/bin/bash
input=$(cat)
file_path=$(echo "$input" | jq -r '.tool_input.file_path')

# Run linter if applicable
if [[ "$file_path" == *.js ]] || [[ "$file_path" == *.ts ]]; then
  npx eslint "$file_path" 2>&1 || true
fi
```

The line `input=$(cat)` reads the script's input, and `jq -r '.tool_input.file_path'` extracts the edited path from it. The `if` test limits linting to paths ending in `.js` or `.ts`. For those, the script runs `npx eslint "$file_path" 2>&1 || true`; any other file type is left unchecked.